**When auto mode first reached Bedrock, Vertex and Foundry in Claude Code, was it on automatically?**

No, it was opt-in. Claude Code 2.1.158 made auto mode available on those three providers, and users had to enable it by setting an environment variable:

```bash
CLAUDE_CODE_ENABLE_AUTO_MODE=1
```

The release also named the models it covered. Auto mode on Bedrock, Vertex and Foundry was offered for Opus 4.7 and Opus 4.8, so using it in 2.1.158 took both the variable and one of those two models. This was the only change listed for that version.